# Annotated Python: preparing inputs for a Security posture comparison

Before a Claude Compliance API job assigns Match, Expected, or Look into to each security control, it reduces its data. A run begins once the day's daily re-read of the Activity Feed completes, so late activities are stored. It takes each linked organization's `uuid` from List organizations and calls the Security posture endpoint once per organization. The Python function below covers the next two steps for one organization: setting aside what cannot be compared, then choosing the newest activity per control. It assumes `created_at` is already parsed into a `datetime`.

```python
KNOWN = {"attested", "changed", "renewed", "cleared", "lapsed"}
SKIP = {"descriptive", "not_applicable", "not_evaluated"}
ALIAS = {"mdm_cowork_required_organization": "mdm_chat_required_organization"}

def prepare(activities, response, seen_actions):
    entries = {c["id"]: c for c in response["controls"]}
    newest, to_flag, absent = {}, set(), set()
    for a in activities:
        if a["action"] not in KNOWN:
            if a["action"] not in seen_actions:
                to_flag.add(a["action"])
            continue
        control = ALIAS.get(a["control"], a["control"])
        if control not in entries:
            absent.add(control)
        elif control not in newest or a["created_at"] > newest[control]["created_at"]:
            newest[control] = a
    seen_actions |= to_flag
    pairs = [(e, newest.get(i)) for i, e in entries.items() if e["status"] not in SKIP]
    return pairs, to_flag, absent
```

- Activities with an unlisted `action` leave the whole check. Persisting `seen_actions` between runs means each new value is flagged for review only once.
- `ALIAS` counts an `mdm_cowork_required_organization` activity toward `mdm_chat_required_organization`.
- Controls in `absent` are reported as not in the response, and never as Passed (`passed`).
- Entries with a status in `SKIP` are dropped, and a run showing `not_evaluated` does not count for that control.
- `newest.get(i)` can be `None`, because a control has one activity or none.